Derek, a help desk technician, has just installed an add-on that links Claude to Microsoft's official documentation, and he is wondering what he has to type to make it work. He also knows that a short answer will not always do, since some jobs call for a whole tutorial.

With the Microsoft Docs plugin, an ordinary request is enough. Derek asks Claude to look up any Microsoft technology topic, such as a Windows question from his ticket queue, and according to the plugin's marketplace listing, Claude automatically searches the official docs.

For the longer jobs there is a second kind of request. When Derek needs a complete tutorial or a detailed API reference, he can ask Claude to fetch the full documentation page. The plugin's full-page fetching tool retrieves it and converts it to markdown.